**Quick check: I can stop a Claude API Message Batch at any point while it's still being processed, right?**

That's right. A Message Batch, which is a batch of Message creation requests, may be canceled any time before its processing ends. The Claude API call is Cancel a Message Batch:

```
POST /v1/messages/batches/{message_batch_id}/cancel
```

Replace `{message_batch_id}` with the ID of the batch you want to stop. Two details are worth checking in your code. The method is `POST`, and the path ends in `/cancel`. The condition on timing also matters: cancellation is offered up to the point when processing ends, so send the request before the batch finishes.